`max_jwt_lifetime_seconds` needs raising on an Anthropic federation issuer when Microsoft Entra `client_credentials` tokens last longer than 7,500 seconds. That can happen to Azure Kubernetes Service (AKS) workloads using Entra Workload Identity if a tenant token-lifetime policy or Continuous Access Evaluation (CAE) extends the token. The **Connect workload** wizard's **Microsoft Entra** tile sets the field to `7500`, so longer tokens fail the exchange for Claude API access with a `401` until it is increased. A higher value also means a leaked Entra token stays exchangeable for longer.